A manager asks what it will cost to test a Claude-based coding agent against the team's bug-fix tasks. The developer has months of production logs, so he takes the typical token count per request and multiplies by the number of tasks.

That shortcut is unreliable. Historical-log surveys and dataset medians are routinely 2-4× off as predictors of eval cost. They don't reflect the mode flags, the cache state, the agentic turn count, or the retries that the eval actually runs. For a coding agent, the number of turns per task in the eval may differ from what the logs captured.

The estimate should come from a pilot, a run of the real eval on a handful of cases, and only from the `usage` data recorded on those pilot rows. The developer runs a few bug-fix tasks through the eval runner and computes tokens and dollars from the measured `usage`.